# Right and wrong references to Canva assets: a comparison

Canva hands back several identifiers and URLs while a design is being made, and the social-content-engine skill in Anthropic's small-business plugin tells Claude which ones to use.

| Purpose | Avoid | Use |
|---|---|---|
| Filling an image field | The upload's `job_id` | `asset.id` |
| Embedding a preview | A `design.canva.ai` URL | The permanent export URL from `POST /exports` |
| Linking as a last resort | A `design.canva.ai` URL | `https://www.canva.com/d/{design_id}` |

On the input side, the `job_id` serves to track an upload. A photo sent through `POST /v1/asset-uploads` is followed by polling `GET /v1/asset-uploads/{job_id}` until `status == "success"`, and the `asset.id` read from that response is the exact value that belongs in the image field of an autofill, the request that populates a template.

On the output side, the skill describes the autofill response's `design.canva.ai` links as short-lived, authenticated CDN URLs that expire within minutes. A markdown image built on one has become a broken gray "Show Image" placeholder by the time the message displays, so the rule is never to re-embed them. Besides exporting, Claude may simply let the native Cowork carousel render the tool result automatically. The permanent edit URL is the final fallback.

Layout matters as well as the URL. Designs listed one by one, each in its own image block, produce the same broken placeholders, according to the skill. Designs presented together in one grouped response trigger Cowork's side-by-side carousel, which renders correctly, and a single prompt beneath it asks the owner which design to keep.